**Troubleshooting: `invalid_request_error` after adding `browser_state` to browser tool results**

*Symptom.* An application running the Claude API browser use tool (`browser_toolset_20260801`) starts reporting tabs and downloads in `browser_state` blocks, and the API begins rejecting its requests. A `browser_state` block is the structured content that lists open tabs in `tabs` and events in `state_changes`.

*Check where the block sits.* It is invalid on an `is_error: true` result and on a result that doesn't answer a browser member call. A single result may hold no more than one.

*Check `tabs`.* A non-empty list needs exactly one entry with `active: true`, and no `tab_id` may repeat.

*Check `state_changes`.* A `tab_opened` entry must point to a `tab_id` present in `tabs`. One `download_id` can't have two state changes in a block. Entries may carry only the fields their `type` declares, and no field may exceed its limits.

*Look for empty placeholders.* Code that always writes `"state_changes": []` breaks the request. When nothing happened, drop the field or the whole block.

*Check tab-management results.* A successful `new_tab`, `switch_tab`, `close_tab`, or `list_tabs` result must contain one `browser_state` block and nothing else, since the API renders these results from it. For `new_tab`, the block also needs exactly one `tab_opened` that matches the active tab:

```json
{
  "type": "browser_state",
  "tabs": [
    { "tab_id": "tab-1", "title": "Documentation", "url": "https://example.com/docs" },
    { "tab_id": "tab-2", "title": "Pricing", "url": "https://example.com/pricing", "active": true }
  ],
  "state_changes": [{ "type": "tab_opened", "tab_id": "tab-2" }]
}
```

*Check neighboring blocks.* Member results accept only `text`, `image`, and `browser_state` content; any other type is refused.